**Retry policy for a compaction request that yields no summary**

*My generic retry wrapper resends the identical request three times. Suitable here?*

Let `stop_reason` shape the retry instead. When an on-demand compaction request on the Claude API (beta `compact-2026-09-04`) comes back as a 200 with empty `content` and no `compaction` block, you have two paths. One is to resend with more room or fewer messages, as the reason suggests: `max_tokens` means the summary was cut off, so raise `max_tokens`, while `model_context_window_exceeded` means the summarization prompt didn't fit, so send fewer messages. The shorter list must still be exactly the `messages` of a request you already sent. The other path is to continue the conversation without a summary.